**Q: Are there hard numbers on the worst offenders in Claude API prompts? I need something concrete to convince our prompt owner.**

Two instructions topped the measurements on benchmark evals of Claude apps:

| Instruction | Change in per-case cost |
|---|---|
| "verify twice" | +48% |
| "be maximally thorough" | +39% |

Per-case cost is the cost of running one eval case. Taken as a pair, these two phrases cost roughly twice as much as every other measured cost-adding pattern combined. Both are short, which is the point to make to your prompt owner: the expense came from the extra actions they triggered, not from their word count.

Present the percentages as a guide to where to look. Your app, model and traffic may differ, so run your own eval with and without the wording before quoting a saving.